**Q: I've run investigator-initiated studies, but this is my first sponsored one. How soon does the publication policy in Anthropic's clinical-trial-protocol skill expect the main paper, and can the sponsor hold it up?**

The target is a primary manuscript within 12 months of study completion, according to the clinical-trial-protocol skill in Anthropic's life-sciences repository. Secondary manuscripts cover exploratory analyses and subgroup analyses.

Sponsor review is part of the policy: the sponsor reads the manuscript to ensure accuracy and to protect confidential information. The skill leaves the review period as a placeholder, "[X] days", and offers 30-60 days as an example, so each protocol supplies its own number. A hold-up is possible, because the sponsor may request delays for patent filing or confidentiality.